AI Agent is ChatPlace's second product, alongside the Virale content agent. It handles Instagram direct messages (DMs) and comments in the creator's documented voice, and it reads text, voice messages, images, videos and forwarded content. AI Agent qualifies leads against the creator's actual products and pricing, re-engages conversations that go quiet, books meetings in Google Calendar, passes lead data into CRMs (customer relationship management systems) and processes payments. Anthropic's case study says the full sales loop closes without the creator needing to be online.